Users of a home-renovation estimator often remember a second price sheet halfway through a conversation with the app's Claude agent. The developer's workaround was to start over in a fresh session that had both sheets.

A restart is unnecessary in Claude Managed Agents, because a session that is already open accepts more files as resources. With the Anthropic Java SDK's beta client, the developer uploads the sheet through `client.beta().files().upload(...)`, which returns `file`, and then attaches it by ID:

```java
import com.anthropic.models.beta.sessions.BetaManagedAgentsFileResourceParams;
import com.anthropic.models.beta.sessions.resources.ResourceAddParams;

var resource = client.beta().sessions().resources().add(session.id(), ResourceAddParams.builder()
    .betaManagedAgentsFileResourceParams(BetaManagedAgentsFileResourceParams.builder()
        .fileId(file.id())
        .build())
    .build());
```

The session ID is the first argument to `add`. The file description is wrapped in `ResourceAddParams`, which lives in `com.anthropic.models.beta.sessions.resources`.